# Troubleshooting: requests refused through the self-hosted Agent Proxy after a settings change

**Symptom.** Sessions that use Claude Code's self-hosted Agent Proxy have requests refused for some credentials, while others succeed.

**Check first.** Look for `SELF_HOSTED_AGENT_PROXY_ACCEPT_INLINE_SECRETS` in the proxy's environment. In the default state, the proxy takes the secrets and tokens Anthropic sends from credentials saved in your organization's settings. A value of `false` turns that off.

**What `false` refuses.** The proxy reports the setting to Anthropic, and Anthropic refuses every request through that proxy that depends on one of four things:

- A secret saved in your organization's settings
- A header value added by a rule in a bundle
- A token for an OAuth sign-in
- A token made from a saved private key or service account key

As a second layer, the proxy rejects any such value that reaches it.

**Why some traffic still works.** A credential that uses a secret reference (`secret:<id>`, pointing to an entry in the proxy's secrets file) is unaffected. The proxy also still receives the runner and session tokens, the Anthropic tokens it keeps and that the Anthropic API accepts directly.

**Fix.** Either move the failing credential's value to the proxy's side and use a secret reference, where its credential type allows one, or return the proxy to its default behavior.

**Related surprise: "We set `false`, so Anthropic holds nothing."** That isn't what the setting does. Anthropic keeps storing what you save in your organization's settings. Also, by default, checks still carry the values contained in your sessions' own requests, among them cookies, API keys in headers other than `Authorization`, and tokens in query strings.